**Telemetry & updates page: telemetry defaults**

The **Telemetry & updates** page of the Enterprise Admin Console is where an administrator turns off Claude Desktop's telemetry. Essential telemetry (crash and error reports) and non-essential telemetry (product analytics) are both on until turned off there. The usual telemetry categories, keys, and egress hosts apply unchanged in this kind of deployment. In Claude Desktop 20.3155.0 or later, the organization's data terms, such as zero data retention, can also turn off essential telemetry.